How many invites are still pending, how many seats exist, and how many people were active this week? A Claude Enterprise organization finds those organization-level numbers, along with daily and monthly active users, in activity summaries. Questions about uptake of skills, connectors, classic projects, or the new projects experience are answered by adoption breakdowns. Both kinds of data come from the Claude Enterprise Analytics API.